**Q: We're on a Claude Team plan and I never touched the Publishing setting. I assumed anything my staff submit waits for my approval. Does it?**

Not by default. On Team plans, **Publishing** starts as "Open," so skills and plugins that users submit are published to the organization library without review. There is one exception: if your organization already had the older **Share with organization** setting turned off, Publishing defaults to "Off," and users don't see the "Publish to org" button.

To approve submissions before they're published, go to Organization settings > Plugins & skills, select the "Policy" tab, and choose "Requires review" under Publishing.